Approximately 70% of user uploads had metadata that was either poor in quality or absent, with descriptions being the main weak point. That was the finding of Scribd, Inc. about its two user-generated content products, Scribd and Slideshare, where the gap made relevant documents hard for users to discover. The company turned to Claude to create metadata automatically, and according to Anthropic's case study this helped address the 70% share that lacked quality metadata.